**Q: I've seen the shorthand example for Claude Code commands where `p` means production. Anything outside the known abbreviations gets rejected as an error, correct?**

Not in that template. The argument transformation pattern in the advanced-workflows reference of the command-development skill, from Anthropic's plugin-dev plugin, expands shorthand with a `case` statement on `$1`, the command's first argument, and lets other values through:

```markdown
case "$1" in
  d|dev) ENV="development";;
  s|stg) ENV="staging";;
  p|prod) ENV="production";;
  *) ENV="$1";;
esac

Deploying to: $ENV
```

Both `d` and `dev` become development, `s` and `stg` become staging, and `p` and `prod` become production. The final `*)` branch catches every other input and assigns it unchanged with `ENV="$1"`. Rejecting bad values is shown in a separate argument validation pattern in the same reference.